A fitness-club chain's admin page turns each add-on's scan finding into a friendly label using a lookup table keyed on `credential-exposure`. After a container rebuild pulled in a newer client library, the label came up blank.

The spelling of `content_scan.reason` in the Plugins API (Claude Enterprise organizations only) depends on a beta header. A request that sends `anthropic-beta: ce-plugins-2026-09-01` receives hyphenated values such as `credential-exposure`. Without the header, the same value arrives as `credential_exposure`. Some releases of the SDK and the `ant` CLI add the header automatically, so upgrading to a release that omits it changes the strings returned.

Normalizing before the lookup handles either form. The field can be `null`, so this Python helper checks for that first:

```python
LABELS = {"credential_exposure": "Exposed credential"}

def label(reason):
    if reason is None:
        return ""
    return LABELS.get(reason.replace("-", "_"), reason)
```